**What an approved prior authorization must include**

Claims processing is the reason given for putting authorization numbers in the proper format, and each number also has to be unique. An approval is not to be issued unless it has both such a number and its validity dates, and Claude is warned against fake or improper number formats. In the decision file template the number follows the pattern `PA-YYYYMMDD-XXXXX`, while the dates go in `valid_from` and `valid_through`. These rules are set by Decision & Notification, Subskill 2 of the Prior Authorization Review skill in Anthropic's anthropics/healthcare repository on GitHub.